**Prompt caching in Claude: the basic mechanism**

Every request to Claude involves computational work on the content it carries. Prompt caching keeps the result of that work so that later requests can reuse it. A request that draws on cached content costs less and runs faster.

The mechanism has two phases. The first request *writes*: Claude processes the content and stores the work in the cache. Follow-up requests *read*: Claude picks up the stored work and does not process that content a second time. For example, an application that sends a long document with the instruction "Please summarize this" writes to the cache on the first call, and a follow-up call carrying the same content reads from it.

Three rules decide whether the read happens.

1. **Caching is requested by hand.** As taught in Claude Academy's course on Claude with Google Cloud's Vertex AI, work on messages is not cached automatically. The developer adds a *cache breakpoint*, a marker placed on a block by giving it the field `"cache_control": {"type": "ephemeral"}`.
2. **The content has to match.** A breakpoint caches the work for everything up to its position in the request. A later request uses the cache only when its content up to and including the breakpoint is identical.
3. **The cache is short-lived.** The same course gives the cache a lifetime of 5 minutes. The feature therefore helps only when the same content is sent repeatedly, a pattern that is very frequent in real applications.

Content after the breakpoint sits outside the matched portion, which is why developers place the marker at the end of the material that stays constant.